# Claude Models on Google Cloud (Anthropic managed): who does what

Claude Models on Google Cloud (Anthropic managed) is a way to call Claude through a Google Cloud project that you own. The work is split between two companies. Anthropic operates the Claude API, and Google Cloud handles access, which means that a caller signs in with Google credentials. Python code can call Claude this way, and Claude Code can use the same project once three variables are in its settings file.

The label "Anthropic managed" matters because Google Cloud offers Claude as two services. In the other one, Google managed, Google operates Claude models as part of Google Cloud's Agent Platform. Each service has its own setup, so the instructions for one are not the instructions for the other.

Three practical points describe the Anthropic managed service.

**Authentication.** The service doesn't use API keys. A developer has no Anthropic API key to obtain, since Google credentials provide the access.

**Organization.** Setup creates a new Anthropic organization for the Google Cloud project. If the company already has an Anthropic organization, the new one is separate from it. The new organization begins with a single workspace, named the Default Workspace. Every person who calls the service needs the ID of that workspace, a value that starts with `wrkspc_`.

**Billing.** Usage is billed through Google Cloud Marketplace. The charges appear on the Google Cloud bill, and no separate invoice arrives from Anthropic. Requests made while trying out the setup are billed too, and so are Claude Code prompts.